**Q: Some Claude Tag API error responses have rate-limit headers and others don't. Is there a rule?**

Yes. It depends on whether the Claude Tag API (beta, Claude Enterprise organizations only) checked the request against its budget, either reads or changes. After that check, the response carries these headers for that budget, whatever its status:

- `anthropic-ratelimit-requests-limit`
- `anthropic-ratelimit-requests-remaining`
- `anthropic-ratelimit-requests-reset`

A request refused before the check gets none of the three. That happens, for example, when:

- the key, scope, or headers are wrong;
- your organization doesn't have the API, so every request returns `404`;
- your organization isn't enabled for changes or has a restricted compliance configuration, so it gets an access error.

Code that reads these headers should tolerate their absence.